A graduate student has a journal's article page open and asks Claude in her browser to summarize it. Claude cannot see the page, so she starts selecting the text by hand to paste it into the chat.

With Claude in Chrome, the browser extension available on paid plans (Pro, Max, Ultra, Team, and Enterprise), a few checks address this symptom:

1. Refresh the page.
2. Make sure the extension is enabled.
3. Check that permission has been granted for the current site.

Timing can also be the cause. Some sites with heavy JavaScript need a moment to load fully, so if the journal's page is still assembling itself, she should wait briefly before asking again.